**Q: Hi all! I figured out that I can pause a deployment from Go, but I can't find `Resume` anywhere. How do I turn it back on?**

The opposite of `Pause` is named `Unpause`. In the Anthropic Go SDK (anthropic-sdk-go), both are beta methods on `client.Beta.Deployments`, and both take a context, the deployment ID, and their own params struct.

```go
paused, err := client.Beta.Deployments.Pause(ctx, deploymentID, anthropic.BetaDeploymentPauseParams{})

unpaused, err := client.Beta.Deployments.Unpause(ctx, deploymentID, anthropic.BetaDeploymentUnpauseParams{})
```

`Pause` sends `POST /v1/deployments/{deployment_id}/pause`, and `Unpause` sends `POST /v1/deployments/{deployment_id}/unpause`. Each returns `*anthropic.BetaManagedAgentsDeployment` along with an error. The params types are distinct, so `BetaDeploymentPauseParams` cannot be passed to `Unpause`.